Anyone following the technical discussion and proposal review for Model Context Protocol (MCP) Inspector V2 can find the agenda at least 7 days before each meeting, and notes afterwards under "Meeting Notes — Inspector V2 WG" in the discussions of `modelcontextprotocol/modelcontextprotocol`. The meeting runs for 60 minutes every Wednesday at 11:00 America/New_York via meet.modelcontextprotocol.io/tag/inspector-v2-wg. It is the Inspector V2 Working Group's Working Session.